A hotel group's central IT team wants to check connector access for roles in a regional subsidiary's Claude Enterprise organization using the group's own key. List Connector RBAC Roles, in the beta Connectors API, allows this through the optional `organization_id` query parameter. A `read:org_audit` or `read:compliance_org_data` key created for all of a parent organization's linked organizations can name a child organization, by UUID or `org_`-prefixed ID, and read it in place of the organization where the key was created.

```
GET /v1/organizations/connectors/{connector_id}/rbac_roles?organization_id={child_id}
```

Any other key may pass only its own organization's ID, and a key with no organization of its own must always send the parameter. Requests need `anthropic-beta: ce-connectors-2026-09-16`. The API is unavailable to Claude Console organizations and those with HIPAA readiness enabled.